`sk-ant-oat01-` is the prefix of the `access_token` that Workload Identity Federation (WIF) returns when a token exchange succeeds. WIF trades an identity token, such as the OIDC JWT that GitHub Actions issues to a workflow run, for a short-lived Anthropic access token used to call the Claude API. The same successful response includes `expires_in`, a value expressed in seconds.